The Claude changelog entry for Claude Code's `/goal` command includes an illustration of a Claude Code terminal. In it, the command is entered with a short completion condition, the statement that must become true before Claude stops looping:

```
/goal the tests pass
```

The terminal first shows the goal as not yet met. It then shows "Goal achieved", so the picture covers both the unfinished and the finished state.